# How to Set Up the Zoom Plugin and Apply Its Session Events Advice

These steps cover the partner-built Zoom plugin for Claude in Anthropic's knowledge-work-plugins GitHub repository, from installation to the guidance in its `cobrowse-sdk` skill.

**1. Install the plugin.** Install the `partner-built/zoom-plugin` directory as a local Claude plugin. The manifest is at `.claude-plugin/plugin.json`, and the bundled Zoom MCP connectors are defined in `.mcp.json`.

**2. Export tokens before using the bundled MCP servers.** Set bearer tokens for the Zoom surfaces that you want Claude to use:

```bash
export ZOOM_MCP_ACCESS_TOKEN="your_zoom_user_oauth_access_token"
export ZOOM_DOCS_MCP_ACCESS_TOKEN="your_zoom_docs_mcp_access_token"
export ZOOM_WHITEBOARD_MCP_ACCESS_TOKEN="your_zoom_user_oauth_access_token"
```

**3. Pick a slash workflow if you need direction.** The plugin's slash workflows are implemented as skills under `skills/`. The `/start` workflow takes a Zoom app idea and routes it to the right product and build path, while `/setup-zoom-oauth` helps choose the auth model, scopes, and redirect flow for a Zoom app.

**4. Drive the interface from session events.** The `cobrowse-sdk` skill has an example page called Session Events, stored at `skills/cobrowse-sdk/examples/session-events.md` inside the plugin. It recommends that an application rely on the SDK's session events to follow lifecycle transitions, meaning the moments when a session passes from one stage to another, and that it update its UI to match each one.

**5. Consult the official references.** The Session Events page does not name individual events or show handler code. It directs readers to two references, labeled "API (official)" and "Features (official)".